**Q: Want to delete a material in Blender. Not sure what depends on it. Can Claude check first?**

It can, using the Blender connector in Claude Desktop. Before you change or delete an object or material, ask Claude to list everything in the file that uses it, including objects, node groups and Geometry Nodes setups, and to say what would break without it. For a material named Glass_Tinted, the request could be:

"List everything in this file that uses the "Glass_Tinted" material, including objects, node groups, and Geometry Nodes setups. Tell me what would break if I removed it."

Claude reads the open scene through Blender's Python API to answer.